Message types 14 to 18 carry the media data in Zoom RTMS, the WebSocket protocol documented in the Zoom Plugin for Claude. Each `msg_type` value marks one kind of content: 14 is audio, 15 is video, 16 is screen share, 17 is transcript and 18 is chat. These messages start arriving after the client has completed the media handshake and sent Ready to Receive (`msg_type` 7).